**Switching Max plan users to Sonnet 4.6 for 1M context**

Max plan users of Claude Code were asked to open `/model` and switch to Sonnet 4.6, which by then had 1M context. The reason was that the 1M-context version of Sonnet 4.5 was being removed from that plan in its favor. Anthropic announced the change in the Claude Code 2.1.49 changelog.